A yoga instructor has filmed a talk on breathing, but it is one unbroken shot with no music, and she has no extra footage or soundtrack of her own. She would like some background music, a few supporting visuals, and muting where it is needed.

Riverside, a video and podcast creation platform, has a connector for Claude that includes audio and media tools:

```
editing_apply_smart_mutes
editing_insert_audio
editing_insert_media_as_scene
editing_get_stock_media
editing_get_stock_music
editing_insert_stock_media
```

Stock material means ready-made media. Judging by the tool names, `editing_get_stock_music` and `editing_get_stock_media` fetch such music and media, and `editing_insert_stock_media` places stock media into an edit. For other additions, `editing_insert_audio` inserts audio and `editing_insert_media_as_scene` brings media in as a scene. Muting is handled by `editing_apply_smart_mutes`. Claude can use these after she connects Riverside from its listing in the Claude marketplace.